A developer who volunteers as IT helper for a network of toy libraries is asked to check a grant-search add-on before the coordinators start using it. He wants an exact list of the actions their AI would be able to call.

The add-on is Community Funding NZ, All Too Human's plugin covering more than 380 New Zealand community grant funders. A tool here is a named action that the AI can call, and the plugin provides eight:

- `flag_funder_detail`
- `get_funder`
- `list_filters`
- `report_outcome`
- `rounds_closing_soon`
- `rounds_opening_soon`
- `search_funders`
- `suggest_funder`

The coordinators do not have to memorise these eight names. They can ask in plain English and let the AI call the tools it needs. The developer can also note that anything submitted through the plugin's feedback tools is reviewed by a person before it changes anything.